One priority to fix this week, an account of what is working, and a note on what can be ignored: those three items make up a weekly marketing summary that spans several channels. It looks across advertising, Google Analytics 4 (GA4), Search Console and the team's store or CRM (customer relationship management) data. The Supermetrics Ads & Marketing Analytics plugin for Claude delivers it through its `briefing` skill.